**The Owner's fingerprint lookup under Certificates**

The fingerprint lookup establishes that your certificate authority (CA) is active on a Claude Enterprise MCP tunnel. You print the SHA-256 fingerprint of `ca.crt`, and an Owner finds it under **Certificates** on the tunnel's page. It is necessary because the OpenSSL certificate and key checks compare only local files. You may skip it only when the CA was added earlier in the same task. If the CA turns out inactive, add it when it was never added, and replace it when it was revoked or has expired.